**`behavesAs` in `inferenceModels` (Claude Desktop, third-party deployments)**

`behavesAs` is a key on `inferenceModels` entries that Claude Desktop v4.29.0 (2026-10-27) added for third-party deployments. It names the Claude model that sits behind a gateway alias or another Model ID that Claude Desktop can't identify. With the key in place, that ID gets the named model's effort levels and limits. The key has a side effect beyond its own entry: once any `inferenceModels` entry sets `behavesAs`, sessions ignore `modelPicker` in people's own Claude Code settings.